**Q: People leave conversations open on our Claude Code self-hosted fleet and walk away. Should I set `--kill-session-after-min 30` to free up those slots?**

That's the wrong flag for abandoned conversations. `--kill-session-after-min` is a backstop for runaway sessions, and its value should be higher than the longest session you expect, such as `--kill-session-after-min 480` for 8 hours. To free slots from conversations that have gone idle, start your runners with `--release-idle-session-min`, such as `--release-idle-session-min 30`. The two flags work together: the idle flag handles inactive conversations, and the kill flag catches sessions that never count as idle. A released session resumes from a fresh clone, without work it hadn't pushed. Self-hosted environments are in public beta on Team and Enterprise plans.